Rahul, an embedded firmware developer on a fresh workstation, added his team's plugin catalog to Claude Code by its SSH address and saw `SSH authentication failed`. He had already confirmed that the repository exists and that he has access.

Claude Code runs SSH in batch mode when it clones a marketplace, which is the catalog plugins are installed from, so nothing can stop to ask him a question. Two conditions must hold. The host must already be listed in `known_hosts`, and this command must succeed without asking for a passphrase:

```shell
ssh -T git@<host>
```

Rahul runs it in his terminal with his git server's hostname in place of `<host>`. If it requests a passphrase, the clone in Claude Code won't succeed. Once the command passes without any prompt, he runs the marketplace add or update again.